The `system.message` event type is off by default for a model that is newer than your self-hosted Claude Managed Agents server's release. That default is the same for every `inference.provider` value: `anthropic`, `bedrock`, `vertex`, `foundry` and `gateway`. The related setting is `system_message_supported`, which belongs to a model entry (a model's entry in the server's settings). Check that setting first, and turn the events on only afterward.